An IT administrator at a design agency, Marguerite, gets a one-line message from her manager: "Please remove the old Claude thing." The agency has one Claude Console organization left over from a pilot and another that the web team uses daily, and the names look alike.

Two checks come before any deletion in Claude Console. First, Marguerite should confirm which specific Console organization needs to be deleted, so she asks her manager for the exact name. Second, she should make sure that all users in that organization are notified ahead of time, because deletion affects every one of them.

Once the name is confirmed and the members know, Marguerite, as a Console Admin, can delete the organization from platform.claude.com/settings/organization. Only Admins can request deletion. A mistake can be undone by Anthropic's Support team only within seven days.